**Q: My understanding is that even with oncall-kit's alert-editor extension enabled, Claude can't touch our existing alert rules. Is that so?**

Yes. The alert-editor extension, an opt-in offered during the Interview phase of Anthropic's `oncall-setup` skill, gives Claude a separate write credential to the alerting tool that is additive-only. Claude may create a new rule after explicit per-rule approval in the channel. It may never modify, delete or silence an existing rule, and it logs every write to `lessons.md`.

Opting in is recorded in `ONCALL.md` and in the access posture of `STACK.md`. The skill asks Claude to present the trade honestly: the extension saves a paste, while the default, where a human installs each drafted rule, keeps "no write credentials to monitored systems" true without asterisks.